**If I ask Claude to share a contact from Bondery, it shows me what's going out before it emails anything, right?**

Right. The share-person skill in the Bondery plugin for Claude emails a contact card to one or more people, but it previews the card's fields first. It then waits for you to confirm two things: the recipients and the fields to include. Nothing is emailed until you have confirmed both. The skill needs Full access, as does the plugin's remember skill, whereas catch-up, get-to-know and reach-out are read only.